**Worked example: a mutual NDA with an exclusivity clause**

Suppose a partner wants to evaluate a company's product and signs the company's own mutual NDA form, sending it back with an added exclusivity clause. This is how the nda-review skill, part of the commercial-legal plugin in Anthropic's claude-for-legal repository, instructs Claude to handle it.

The first question is which side the company is on. Mutuality does not remove that question, because the skill looks at whose paper it is and which direction the evaluation runs. Here the partner is evaluating the company's product, so the company is sales-side. Had the company been evaluating the partner's product, it would be purchasing-side, and an unclear case would prompt Claude to ask.

Next comes the scope check, which precedes review of the NDA-specific provisions and tests whether the document does more than its name suggests. The skill lists what mutual commercial NDAs can hide: standstills, licensing grants, exclusivity, non-solicits, non-competes, IP assignments, rights of first refusal, most-favored-nation clauses, and arbitration or jurisdiction clauses governing far more than confidentiality disputes.

Exclusivity is an obligation beyond confidentiality, so the rating is automatically YELLOW, whatever the analysis of the NDA terms shows. Filling in the skill's template, Claude would write:

> This document is labeled an NDA but contains exclusivity. It's more than an NDA. Route for attorney review.

In the skill's three-color scheme, YELLOW means that a lawyer needs to look at one or two specific things. GREEN should require only a signature, and RED stops an agreement before time is wasted. The skill assumes that most inbound NDAs are fine and a few have landmines, and it aims to sort them in under a minute.